Five parts have to fit on a single, professionally formatted page when an anonymous sell-side teaser is drafted. A header comes first, followed by a company description and then investment highlights. A financial summary is next, and a transaction overview closes the page. This layout is Step 2, "Teaser Structure", in the workflow of the teaser skill, which is one of the skills in the Investment Banking plugin of Anthropic's GitHub repository anthropics/financial-services.